A regional sales lead has just taken over a new team. Before changing anything on his calendar, he wants to look things up: where he has free slots, what his week holds, how much focused time he gets, who his colleagues are, and what was said on a video call he missed.

Reclaim.ai's Claude marketplace listing names eight scheduling and lookup tools that bear on those questions. For time and schedule, there are `find_open_time`, `suggested_times`, `get_schedule` and `focus_stats`. For people and settings, the listing shows `get_user_preferences`, `get_org_relationships` and `search_contacts`. It also includes `get_zoom_meeting_summary`. According to the listing, Reclaim.ai works with Microsoft Outlook and Google Calendar, and finding time to meet with coworkers is one of the workflows it supports.